`call_id`, `call_history_uuid` and `call_element_id` are the three fields on which the Zoom plugin's Zoom Phone migration notes recommend standardizing storage. The advice is the first item of the compatibility strategy in those notes, which belong to the phone skill of the partner-built Claude plugin. Two of the names also appear as path parameters in the newer endpoints, `GET /phone/call_history/{call_history_uuid}` and `GET /phone/call_element/{call_element_id}`.